A banner at https://claude.ai/settings/claude-code#pr-steward tells a pull request author one of two things: their organization has turned off PR Steward, or the GitHub account they connected on that page is excluded. Having the author open it confirms whether Claude Code's PR Steward is off for the repository or for their account. The change needs an Owner or a Claude Ship admin of the Claude organization, who can add the repository or adjust which authors PR Steward works for.